Getting a Flutter app into and out of a Zoom Video SDK session typically takes four steps, split between server and client. The backend acts first by signing a short-lived Video SDK JWT. After that the Flutter app initializes the SDK and binds its event listeners, then joins the session and activates media and helpers. Finally it leaves and performs explicit cleanup. This sequence is the typical flow given in Flutter Video Sessions, a use case in the partner-built Zoom plugin for Claude.